**Q: I've run plenty of security scans, and the slow part is always deciding what to fix first. My understanding is that the StackHawk HawkScan plugin for Claude Code goes past reporting and hands my agent an ordered set of work. Is that accurate?**

Yes. The plugin's Claude marketplace listing says it "transforms security findings into prioritized fix tasks for your coding agent." The input is the set of security findings from a HawkScan DAST (dynamic application security testing) scan. The output is a set of fix tasks, which are prioritized and intended for your coding agent. The listing describes this alongside the plugin's other two jobs, generating stackhawk.yml configs and running scans via CLI or Docker.